**Getting a 400 after pointing our shared client at Claude Sonnet 5. I already deleted `temperature`. The wrapper still sends `top_p` and `top_k`. Are those the culprit?**

Those two would cause it. On Claude Sonnet 5, setting any of `temperature`, `top_p`, or `top_k` produces a 400 error, so removing only one of the three doesn't clear the problem. The constraint is new for Sonnet-class models, which is why a wrapper written for an earlier Sonnet model may still be sending them.

Strip all three parameters from Claude API requests as part of the migration. Where you used to rely on `temperature` for stylistic variety, write system-prompt instructions that guide the tone and variety you want from Claude Sonnet 5.